A controller reports a defect that blocks her quarter-end work and confirms the submission. She wants to know what happens next, and what to do if it does not go through.

Step 6 of `tres-request-skill-update`, the feedback skill of the TRES Finance plugin for Claude Code, covers both outcomes. On success, Claude tells her: "Your feedback has been submitted — thank you! The team will review it." Because her feedback is a bug or blocker, Claude adds: "If this is urgent, reach out to the team directly as well."

If the call to the TRES MCP tool `save_ai_conversation_feedback` fails, the skill has Claude surface the error from the tool and make two suggestions. She should check that her TRES API token is valid, and she can try again, since it may be a transient issue.